**Q: Mixed fleet, Windows and Mac. Can Claude Desktop's status line run a different program per OS?**

Yes, from Claude Desktop v4.16336.0 (2026-11-03). That release gave the managed `sessionStatusLine` setting a new member, `platformOverrides`, which names a separate program for `win32`, `darwin` or `linux`. You don't have to cover all three, because a device on a system that you omit falls back to the program in the setting itself.

Timing matters for the rollout. An older Claude Desktop version that finds `platformOverrides` in the setting rejects all of `sessionStatusLine`, including the setting's own program, and those users get no status line. Finish updating every device before you add the member.